**Been hunting for a ZDR request form that works for every Claude platform. Does the route differ for Foundry versus the direct API?**

It does. The contact for zero data retention (ZDR, here meaning Legacy ZDR) depends on your platform:

- **Claude API:** Reach the Anthropic sales team at claude.com/contact-sales.
- **Claude Platform on AWS:** Ask your Anthropic account representative.
- **Claude Models on Google Cloud (Anthropic managed):** Ask your Anthropic account representative as well.
- **Claude in Microsoft Foundry:** Follow Anthropic's separate guidance, "Legacy ZDR on Claude in Microsoft Foundry", which also tells you where ZDR is enabled.

If you use more than one platform, match each request to the contact for that platform.